**The `Plugin directory does not exist` error popped up once in my Claude Code session and hasn't come back. I assume it sorted itself out?**

Silence doesn't confirm that. Claude Code shows this hook failure only once per session for each hook event and command, so a hook can go quiet while it still points at a directory that's gone from disk.

To find out the real state, run `/reload-plugins` at the Claude Code prompt and read what it prints. `Reloaded:` with no errors line tells you the plugin's hooks no longer point at the missing directory. An error count, or a line telling you to use `--force`, means there's more to do.